**Passing a service's string output back to Claude in Java**

An existing object, say a `WeatherService` whose `currentWeather` method gives back a `String`, can do the real work of a tool in the Claude Java SDK's beta tool runner, the helper that executes tool calls automatically. The tool's function is a lambda, which lets it call that object directly. Its return type is `BetaToolResultBlockParam.Content`, so the text gets wrapped with `BetaToolResultBlockParam.Content.ofString()`.

```java
input -> BetaToolResultBlockParam.Content.ofString(
    weatherService.currentWeather(input.location, input.unit))
```